If an app that reaches Claude through App Attest (the `.appAttest` mode of the beta Claude for Foundation Models Swift package) is compromised or retired, its access can be cut off for good. Existing tokens stop working, devices get no new ones, and all bundle IDs registered together are affected. Coming back requires a fresh app integration and an app update carrying the new client ID. The control is **Revoke**, in the three-dot **More actions** menu ending the integration's row on the Claude Console App integrations page.